# Four mistaken beliefs about vaulted keys in Claude Managed Agents

An `environment_variable` vault credential gives sandbox code an opaque placeholder. Anthropic substitutes the secret into outbound requests, in the places (header, body) that the credential's `injection_location` enables. The type is unavailable with self-hosted sandboxes. Several reasonable-sounding assumptions about it are wrong.

**"Adding a host to the credential opens the network path."** The credential's `networking.allowed_hosts` determines which requests use the secret, not which requests are allowed. Reachability belongs to the environment, which needs `unrestricted` networking or the host in its own `allowed_hosts`. Both layers must cover the domain or the substituted request fails.

**"A placeholder in a disabled location gets removed."** It is left exactly as written, and the third party receives the literal string. A header-only credential paired with an API that reads its key from a form field or JSON field produces that service's own authentication error.

**"I can pause a credential by turning both locations off, or reset it with `null`."** At least one location must stay enabled. A create or update that would disable both returns 400. An explicit `null` also returns 400, whether it is given for the whole object or for `header` or `body`. Each of these fails:

```json
{"injection_location": {"header": false, "body": false}}
{"injection_location": null}
{"injection_location": {"header": null}}
```

Omit what you do not want to set.

**"Anything derived from the secret is hidden as well."** Substitution works only in the outbound direction. If a sandbox client exchanges the secret for a session token, as in an OAuth client-credentials grant, the token arrives in the sandbox unredacted. Run the exchange yourself and put the resulting token in the vault.